`project_key_for_directory()` in the Claude Agent SDK for Python produces project keys that are already safe for the Redis reference session store, and the SDK's UUID session IDs are safe too. Safety here concerns the colon: the adapter uses `:` as its key separator. If you derive a `project_key` or `session_id` outside the SDK, make sure it cannot contain `:`, because collisions would mix data across keys.